**Q: Does the amendment-history skill start every run by asking me whether I want a summary or a clause trace? I was told it always checks.**

It doesn't always check. The amendment-history skill in the commercial-legal plugin of Anthropic's claude-for-legal repository tells Claude to detect the mode from your request and not to ask which mode to run unless the request is genuinely ambiguous. The two modes are a summary of all changes and a trace of one provision. In the ambiguous case, the skill specifies a single question:

> "Summary of all changes across the contract, or trace a specific provision — like indemnity, liability, or termination?"

Otherwise, naming a provision leads to the trace and naming none leads to the summary.